**Can I treat the Claude sign-in endpoints as frozen?**

*I like to write an auth integration once and leave it alone for years. OAuth endpoints don't usually move. Same for Sign in with Claude? And is there a separate beta contract?*

Don't count on it staying fixed. Sign in with Claude is a Beta Service, meaning prerelease software. Its endpoints, its parameters, and its behavior can all change during the beta, and it might not be suitable for production use. That includes details like the authorization endpoint and its query parameters, so plan to revisit the code.

As for terms, the service is provided under your agreement with Anthropic, such as the [Commercial Terms of Service](https://www.anthropic.com/legal/commercial-terms), and the [Service Specific Terms](https://www.anthropic.com/legal/service-specific-terms).